A full quit and relaunch of Claude Desktop on third-party (3P) is the fix when a configuration was applied while the app was running. In that situation the app can show the standard claude.ai sign-in screen instead of the home screen, which means that the profile or local configuration on the device was not read. Quit the app completely, then open it again.